A librarian named Tobias is wiring up a catalog helper and has limited which tool results can supply links for Claude to fetch. Now he needs to know how to write each tool's entry in that filter's list.

In the Claude Messages API, each entry in a web fetch tool filter's `tools` list is a `WebFetchURLSourceToolReference`. It has two fields: `type`, set to `"tool_reference"`, and `name`, a string. For his own catalog tool, the entry looks like this:

```json
{"type": "tool_reference", "name": "search_catalog"}
```

The name has to point at something real in the request. A `WebFetchURLSourceToolReference` must name a tool declared in that same request's `tools[]`, so Tobias has to make sure `search_catalog` also appears there whenever he lists it in the filter.